Aisha's report on admin activity ran fine for a team of 20 people. When she extended it to a 400-person division and listed every one of them in a single call to Claude for Government, the server answered with status `414`.

Her request outgrew the size limits of the Claude for Government Compliance API, the read-only endpoint for audit events. A URL over 8 KiB, or one with more than 256 query parameters, returns a `414`. The `actor_ids[]` filter, which returns only events performed by the listed actors, is repeated once per value, so 400 values exceed the parameter limit.

When `actor_ids[]` is the only repeated filter, a request should carry at most 135 values. Aisha splits her 400 IDs across three requests of 135, 135 and 130 values and merges the results.